**Reading the result of a Claude Tag channel lookup**

The channel lookup in the Claude Tag API (beta, Claude Enterprise only) has two outcomes, and each sets your next Terraform step.

- **Not returned:** add an `anthropic_beta_claude_tag_slack_channel` resource for the Slack channel.
- **Returned:** the channel is already set up, so import it or write each setting that you want to keep.

Skipping both options for a returned channel is costly, because the first apply clears the stored settings you left out and they can't be restored.